# Briefing: reported results for Praxis AI's digital twins

**Subject.** Praxis AI uses Claude in Amazon Bedrock to power digital twins of professors, which are virtual teaching assistants for college students. The figures below come from Anthropic's customer case study on Praxis and from Praxis CEO David James Clarke IV, whom it quotes.

**Growth.** Usage of the Praxis platform across higher education increased 15x. Clarke gave the period as 6 months.

**Engagement.** Of students, 75% regularly interacted with the digital twins. The corresponding rate for generic AI tools or chatbots was 14%.

**Grades overall.** Class averages improved by a full letter grade after professor digital twins were implemented.

**Grades in two courses.**
- A bioinformatics professor at Clemson University had struggled to give timely feedback to his 125 students. Once his twin was in place, engagement soared and average grades rose significantly. No exact figure accompanies that rise.
- At another university, a social sciences professor's twin fielded 2,000 student questions per week, and the average grade moved from a C to a B.

**Faculty time.** Clarke said Praxis had seen "up to 70% time savings for faculty." He attributed the savings to the AI handling repetitive queries, which leaves professors free for high-value interactions with students.

**Attribution.** The 6-month period and the faculty time savings are Clarke's statements. The engagement rates, the letter-grade improvement and the two course accounts are given by the case study in its own voice.